**Q: My proxy rules allow GET and PATCH on /v1/environments/{environment_id}, since updates are normally PATCH. Is that right for the Anthropic Go SDK?**

No, the update is a POST. In the beta namespace of the Anthropic Go SDK, `client.Beta.Environments.Update` sends POST /v1/environments/{environment_id}. The read half of your rule is correct: `client.Beta.Environments.Get` sends GET on that same path.

```go
// query is an anthropic.BetaEnvironmentGetParams
env, err := client.Beta.Environments.Get(ctx, environmentID, query)

// params is an anthropic.BetaEnvironmentUpdateParams
updated, err := client.Beta.Environments.Update(ctx, environmentID, params)
```

Each method takes the environment ID as the string after `ctx`, and both return `*anthropic.BetaEnvironment` along with an `error`.